One identity server does double duty at an insurance brokerage. It signs employees in to the self-hosted Claude Managed Agents deployment, and it will also issue tokens to quoting agents. A shared token template stamps the same audience values on everything.

That template is a hazard once the server accepts workload authorization grants, the signed JWTs that the deployment trades for agents' access tokens. When an authorization server also issues the deployment's single sign-on tokens, its administrator gets the `audiences` of the deployment's `auth.issuers` entry and keeps those values out of agents' tokens.

The reason is that an MCP server receives the agent's token. If that token carried one of those audiences, the MCP server could use it to call the deployment's API. The brokerage should give each agent token an audience that only the MCP server in `resource` accepts.